**Why cloning or pushing to GitLab fails in Claude Tag**

If Claude tries to push to a GitLab project over HTTPS, or to clone a private one, the attempt fails even though GitLab is connected in Claude Tag. The cause is the kind of request: git traffic is not authenticated by the connector's token, which is applied only to GitLab API calls. GitHub is the route for getting a clone into the session workspace, while the GitLab connector remains an API-only integration.